"Transports and communication" is the second of three parts in "Model Context Protocol: Advanced Topics", a Claude Academy course on the Model Context Protocol (MCP). It holds five lessons, in this sequence:

1. "JSON message types"
2. "The STDIO transport"
3. "The StreamableHTTP transport"
4. "StreamableHTTP in depth"
5. "State and the StreamableHTTP transport"

The fifth of these is the last lesson before the course quiz.